An office manager added a captioning service's key through the Console so that a training-video agent on Claude Managed Agents could submit jobs. The service expects the key as a JSON field in each request and rejects every submission with its own authentication error.

An `environment_variable` vault credential created in the Console is header-only by default. The sandbox holds a placeholder that is replaced on the way out, and with body injection off, the placeholder in the JSON field passes through literally.

There are two fixes. Tick body injection in the Console form, or `POST` the credential with:

```json
{ "injection_location": { "body": true } }
```

Updates merge `injection_location` fields individually, so header substitution stays on. The body is the broader exposure surface, since it often carries content the agent is working with, so enable it for services that read the key there.